**The team creation page for Claude Team plans**

The team creation page is where a new Claude Team plan begins, and the first step there is naming the team. Customers can create multiple teams by purchasing multiple Team plans, navigating directly to this page for each new one. This route applies to Team plans; customers interested in multiple Enterprise plans reach out to Anthropic's Sales team.